**I remember roughly what Claude cost per token when I last built something, so I was going to quote a client from memory. Then I saw names like Claude Fable 5.2 that I don't recognize. Where do I confirm?**

Go to the Pricing page of the Claude Platform documentation, at platform.claude.com/docs/en/about-claude/pricing. It publishes current per-token prices for every Claude model, so use it in place of remembered figures. Look up the specific model you plan to run. That matters for prompt caching too, since the price of a cache read differs by model and no single figure holds for all of them. When you are deciding between models for the quote, Anthropic recommends comparing cost per completed task rather than the per-token rate.